# Questions administrators ask about allowedMcpConfigFlagServers

The managed Claude Code setting `allowedMcpConfigFlagServers` (v2.1.359 or later) lists MCP servers that an app may pass with the `--mcp-config` flag while `disableSideloadFlags` is on.

**What does the setup for Xcode look like?**
Xcode names its MCP server `xcode-tools`, so `managed-settings.json` contains:

```json
{
  "disableSideloadFlags": true,
  "allowedMcpConfigFlagServers": ["xcode-tools"]
}
```

**Does this prove that the server really is Xcode's?**
No. The name is the only thing Claude Code compares. A user could label any server `xcode-tools` and load it with `--mcp-config`. Restricting what can run takes a managed allowlist of commands or URLs.

**We already have an `allowedMcpServers` allowlist. Is the new key enough?**
It isn't; the app's server needs an allowlist entry too. For Xcode in its default location, add `{ "serverCommand": ["/Applications/Xcode.app/Contents/Developer/usr/bin/mcpbridge"] }`. Organizations whose other stdio servers are listed by name add `{ "serverName": "xcode-tools" }` instead.

**What happens to plugins passed on the command line?**
Whenever the app passes a listed server, Claude Code skips plugins given with the `--plugin-dir` flag.

**Will it work if we deploy `managed-mcp.json`?**
It won't. With that file deployed, the app's `--mcp-config` servers are still rejected, whether or not their names are listed.